**Q: Where are Claude Code's Remote Control debug logs? I ran with `--verbose` and can't find them where an older note of mine says to look.**

Look in this folder:

```
~/.claude/child-logs/
```

Claude Code 2.1.326 (November 16, 2026) changed the destination of Remote Control's session debug logs, the ones written under `--verbose`, to `~/.claude/child-logs/`. A note written before that release may point to a different place. The change covered the session debug logs that Remote Control writes under the `--verbose` flag, so keep that flag on when you want them. If you are unsure whether your installation includes the change, run `claude --version` to check.